**Does Claude Code let me control the diff of files that changed during a Bash command? I want it on for one project session and off for another.**

`CLAUDE_CODE_BASH_EDIT_DIFF` handles both, on Claude Code v2.1.269 or later. A value of `0` turns off the diff of the files that changed while a Bash command ran. A value of `1` records that diff in every permission mode. A shell variable lasts for its terminal session, so you can set it differently in each terminal:

```bash
# Terminal A: record the diff in every permission mode
export CLAUDE_CODE_BASH_EDIT_DIFF=1

# Terminal B: no diff
export CLAUDE_CODE_BASH_EDIT_DIFF=0
```

If the `bashEditDiffEnabled` setting says something different, the environment variable takes precedence.